**Support bot and background agent, both going to Claude Haiku 5.5**

*We run a help-desk chatbot and an overnight agent on Claude Haiku 4.5. Can we swap in Claude Haiku 5.5 and keep both prompts as they are?*

Review them first. Anthropic's "Prompting Claude Haiku 5.5" guide names eight areas where prompting differs from Claude Haiku 4.5. For the chatbot, the obvious one is system prompt adherence in chatbots. For the agent, look at early stopping in long agent prompts and, if it writes code, verification on coding tasks. The other five could touch either product: mid-turn user messages, JSON output with your own tools, search, effort levels and safeguard refusals. Read that guide before the general prompting techniques, then mark which of the eight areas each of your prompts depends on.